**`compact_20260112` in an async tools conversation**

`compact_20260112` is the edit behind compaction at a token threshold, and it works with async tools on the Claude API. It isn't the `compaction` parameter, which async tools don't support. Ordinarily, the messages ahead of a `compaction` block can be discarded. The exception is an async call that was still running at the block: those earlier messages must stay so that the call can accept results. They must also stay after that call ends, until the compaction rules allow dropping them again.